**Q: How do I get the check run ID for Claude's review of a GitHub PR from the shell?**

Use the GitHub CLI to list the check runs on the pull request's head commit, then take the `id` of the run named `Claude Code Review`. That is the check run that Code Review, Claude's managed pull request review service, posts with its findings. Replace `OWNER` and `REPO` with your repository owner and name, and `<commit-sha>` with the pull request's head commit:

```bash
gh api repos/OWNER/REPO/commits/<commit-sha>/check-runs --jq '.check_runs[] | {id, name}'
```

If the commit has had more than one `Claude Code Review` run, for instance after someone clicked **Re-run**, GitHub lists only the newest one.